During a cleanup, Marcus, who administers Claude Enterprise for a retail chain, sees that a dozen company plugins share the same install rule. He can't tell whether someone chose it for each plugin or whether it simply came from the collection they sit in.

The Plugins API gives a direct answer in the boolean `organization_installation_preference_inherited`. For an organization-owned Plugin it is true while the Plugin has no organization-wide setting of its own. In that state, `organization_installation_preference` shows the default of its plugin marketplace.

```json
"organization_installation_preference": "available",
"organization_installation_preference_inherited": true
```

Here `available` is the marketplace's default, not a per-Plugin decision. For a member-owned Plugin the inherited field is null, so Marcus should filter on `true` explicitly and leave the null rows out of the comparison.